A hook that needs to know how long a tool took to execute can read that figure from its input in Claude Code 2.1.119 and later. The measurement leaves out permission prompts and PreToolUse hooks and counts tool execution time. It is supplied to `PostToolUse` hooks and to `PostToolUseFailure` hooks, in a field named `duration_ms`.